A reply in Slack saying that the workspace isn't set up for Claude Tag points to a missing pairing: no Claude organization has connected that workspace. Both mentions and messages receive this response. It differs from the case of a paired workspace, where a channel left on **Legacy (disabled)** produces a notice or no reply. The not-set-up reply is what `@Claude` sends in an unpaired workspace.